**Install location for a headers helper**

A headers helper is the executable, named in `headersHelper`, that prints request headers for a managed MCP server in Claude Desktop on 3P. Install it on every device in a folder that only administrators can change, because Claude Desktop runs it under each user's operating-system account. Any script that `headersHelperArgs` names needs the same kind of folder. On Windows, choose a folder under `C:\Program Files`, and write the full path with its drive letter rather than a variable such as `%ProgramFiles%`.

```json
"headersHelper": "C:\\Program Files\\Corp\\corp-sso-token.exe"
```